**Q: Surely retrying failures costs more than just running Claude Opus 5.5 at `high` the first time?**

Anthropic measured the opposite when the first pass runs at `low`. On its subset of SWE-bench Pro, a coding benchmark, it compared two policies for effort, the setting that trades cost for intelligence:

| Claude Opus 5.5 policy | Solved | Cost |
| --- | --- | --- |
| `low` first, then `high` on its failures | 96.4% to 97.5% | About $0.17 USD |
| Everything at `high` | 94.8% to 95.8% | $0.29 USD |

Escalating from `low` solved more problems and cost less. The figures were computed task by task from the Claude Opus 5.5 runs, and the escalation range spans different run pairings. To apply the policy, you need a way to tell which tasks failed so that only those get re-run.